**Lab: create a Claude Tag JWT credential in Python, then adjust its claims**

You need a Claude Enterprise organization, since the beta Claude Tag API is limited to those, plus a Bundle ID and `private-key.pem`.

**Part 1: create.** Pass the Bundle ID first, by position.

```python
from pathlib import Path

import anthropic

client = anthropic.Anthropic()

credential = client.beta.organization.claude_tag.bundles.credentials.create(
    "capp_011CZkZjLP1cWxj5EtMmdgbq",
    display_name="Customer records",
    allowed_hosts=["crm.example.com"],
    auth={
        "type": "oauth2_jwt_bearer",
        "private_key": Path("private-key.pem").read_text(),
        "token_endpoint": "https://login.example.com/oauth2/token",
        "issuer": "crm-client",
        "audience": "https://login.example.com",
    },
)

print(credential.id)
```

The JSON Web Token (JWT) that Claude Tag signs has `iss` set to `crm-client` and `aud` set to `https://login.example.com`; both source fields are required. The optional `subject` (`sub` claim) and `scope` (`scope` claim) are unset, and validity is the default 300 seconds, because the integer `jwt_lifetime_seconds` was omitted.

**Part 2: trigger an error.** Send this body to `POST /v1/organizations/claude_tag/bundles/{bundle_id}/credentials/{credential_id}`:

```json
{"auth": {"type": "oauth2_jwt_bearer", "scope": "records.read"}}
```

The reply is `400` with `credential_auth_required`, because a setting in `auth` changed and no secret came with it. Adding or replacing a host without the secret fails the same way.

**Part 3: fix it.** Repeat the request with `private_key` in `auth`. For this type, as for `gcp_service_account_key`, only the fields sent change, so `issuer` and `audience` survive; `null` would reset an optional field. With `bearer` or `basic`, the whole `auth` object would be replaced. The `type` value must stay the same, and switching types takes a delete followed by a new credential.

**Part 4: verify access.** `scope` travels in the JWT alone. If the service doesn't read it there, the access token may allow more or less than you asked for.